**Q: My bookkeeper says QuickBooks has been a Claude for Small Business partner since the beginning. Is she right, and who else was there at the start?**

She is right. When Anthropic announced its expanded release of Claude for Small Business, it thanked seven original and continuing partners: Intuit QuickBooks, PayPal, HubSpot, Canva, Docusign, Google Workspace and Microsoft 365. These are the partners Anthropic calls original for the product, which launched in May as a set of connectors and ready-to-run workflows. The later release added 27 new integrations on top, with tools such as Shopify, Xero, Stripe and Salesforce.